A pin on a shared Claude artifact can be meant for the entire organization or for a single group. To tell the two apart in the Compliance API activity feed (`GET /v1/compliance/activities`), check whether the `claude_artifact_organization_pin_updated` activity names a group. An organization-wide pin carries no group, while a group pin gives that group's tagged ID in the optional `group_id` field. The artifact that gained or lost the pin is identified by its tagged ID in `claude_artifact_id`.